`const` and `enum` accept only strings, numbers, booleans, or nulls in a schema for Claude structured outputs. Within that range, the output matches the listed values exactly. An enum holding a complex type returns a 400 error from the Claude API. This applies to JSON outputs and to tools with `strict: true`, and some rules differ on Claude 5.5 and earlier models.

```json
{
  "type": "object",
  "properties": {
    "kind": { "const": "ticket" },
    "priority": { "enum": [1, 2, 3] }
  },
  "required": ["kind", "priority"],
  "additionalProperties": false
}
```